**The Analytics settings in Claude**

The Analytics settings hold usage analytics for Claude Team and Enterprise plans. A Primary Owner or Owner opens them by clicking their initials in the lower left corner and selecting Analytics from the menu. The Overview page is accompanied by four product-specific options: Chat, Claude Code, Claude Design and Cowork. A further option, Surveys, lets the owner ask users directly about their experience with Claude.